**Tracing what changed a plugin's served version**

The version that a Claude plugin serves can be updated in several ways. Its owner or an administrator may pick one, a version that was saved or synchronized may take over, or a library submission that was accepted may be published into the plugin. The Compliance API activity feed, `GET /v1/compliance/activities`, logs such updates under the type `claude_plugin_served_version_updated`. To learn what caused a particular update, read that activity's `trigger`, which is `manual`, `save`, `marketplace_sync`, `library_publish` or `unspecified`.